A proof of concept (PoC), in Anthropic's guide "Using LLMs to secure source code" (May 27, 2026), is an artifact such as a script, crashing input or failing test that demonstrates a vulnerability. If a team can sufficiently reproduce its production environment in a sandbox, the guide says to prompt the verifier agent to build and execute a reproducible PoC. A PoC that works lets the team conclude the finding is exploitable. The guide warns that the inverse does not hold: failing to produce a working PoC is not proof of a false positive.